**We tried a new CA and backed out. Surely it's safe to leave off the expected list?**

*Our Claude Enterprise MCP tunnel is on its original certificate authority again, so I figured only that fingerprint belongs in the compromise check.*

That depends on what your proxies could be serving. After a return to the old certificate authority (CA), add the new CA's fingerprint to the list of expected CAs if any proxy might still serve a certificate from it. Proxies on added hosts count.

The list is what the Owner compares with **Certificates** on the tunnel's page, so it has to include every CA that a proxy might still serve. Requests fail immediately on any install that still uses a CA once it is revoked.